**We deleted an open case file and never saw it close**

*Our queue worker removes each object from `review-cases/` after ingesting it. No closed status ever shows up. Why?*

The deletion is the cause. In Enterprise Frontier Safeguards (beta on Claude Platform), Anthropic updates a Safety Case file in place, for example when the case closes. If Anthropic can't find a valid file, it doesn't write a closed one.

Change the worker so that it only reads from `review-cases/`. A Safety Case file must not be deleted while its `status.type` is `open`, and it should not be moved or edited either. Your team's answer belongs in a separate response file under `review-responses/`.